A procurement assistant compares supplier quotes. Some of its tools are functions in the company's own backend, such as a purchase order lookup, and others are not run by that backend at all. One loop, written for Claude Opus 5.5, reads each response, runs what it must and sends the next request. The developer assumes the loop can stay untouched on Claude Opus 5.6.

On Claude Platform these two kinds are client tools and server tools, and using both brings a migration step: check your tool loop. It applies to Messages API code from any starting model, including Claude Opus 5.5, whose thinking and tool choice settings carry over. Run conversations that exercise both kinds of tool on `claude-opus-5-6` in a development environment and follow the loop through each turn. Code with only one kind of tool can skip this step.